**Owner-provisioned skills on the Customize > Skills page**

On Claude's Customize > Skills page, owner-provisioned skills carry a visual indicator. These are the skills that an organization owner on a Team or Enterprise plan has distributed to everyone, and the mark lets users tell them apart from other skill types, such as personal or shared skills. Users can also click any skill on the page to preview its contents and description.